**I've shipped an agent on the Claude SDK browser toolset. Do the same constructor options carry over to the computer toolset?**

Three of them do. `BetaAbstractComputerToolset20260801`, the beta class for the computer use tool in the Python and TypeScript SDKs, accepts `configs`, `confirm`, and `tool_configs` (spelled `toolConfigs` in TypeScript). You pass these the same way as for the browser class.

The browser-only pieces are missing from it. The computer class has no URL policy, the check the browser toolset applies to `navigate`. It has no file policy, which in the browser toolset vets upload paths. It also has no state report. Leave those options out when you port your setup to a desktop driver.